Asked to review a teammate's first model-judged approval question, Henrik opens a short YAML file and wants to know what each line controls before he signs off.

The file is a `def.yml`, which defines a custom classifier in Claude Approvals (public beta for Team and Enterprise organizations). A classifier is a question about a pull request whose answer an approval rule can use. The example his teammate followed is saved at `.claude/classifiers/change_risk/def.yml`, and each key does one job:

| Key | Job |
| :- | :- |
| `version` | The format's version, `1` |
| `description` | One line that says what the classifier asks |
| `model` | The Claude model that answers, such as `opus` |
| `prompt` | The question |
| `outputs` | The answers the model picks from |

Henrik checks that the `prompt` explains each answer listed in `outputs`. If he meets `inputs`, `tools`, or `budget`, those are valid too, since a definition can also set them.